**Q: I rendered the MCP tunnel chart and spotted a second ServiceAccount for certificate renewal. Do I need another federation rule for it?**

No, the Workload Identity Federation rule doesn't have to cover it. With programmatic access, the Anthropic Helm chart for MCP tunnels (research preview on Claude Platform) runs a CronJob once a day that renews the server certificate as needed. It runs under a ServiceAccount separate from the setup component's, with a name also derived from the Helm `fullname`.

Renewal happens locally, and the CronJob makes no calls to the Tunnels API. The only permissions it needs are Kubernetes RBAC, which the chart grants.